**Where did the calendar go on the Routines page at claude.ai/code? And did anything change for admins setting up cloud environments?**

The calendar view was removed in the Claude Code 2.1.271 release. Claude Code on the web gave the Routines page on claude.ai/code a new layout with two tabs, Yours and Templates, and two-column routine cards that show run status. For admins, the same release added a Custom network access option to the Cloud environments editor in admin settings. It comes with the same allowed-domains list that the environment dialog on claude.ai/code offers.